**How much did one escalation cost in a Managed Agents session?**

To find out what a single call to a stronger model cost, do not look at the primary thread's figures. In the Claude Managed Agents beta, a working model can consult an advisor model mid-turn, and each such consultation runs as a session thread of its own with separate accounting. Pricing takes two steps: pick up the thread id from the consultation's `session.thread_created` event, then read the `usage` of the thread with that id. The record that carries the cost is the advisor thread.